Ruben sells irrigation equipment mainly to farm managers, and also to home gardeners. His copy has to work in a manual, a social post and a sales sheet without seeming to come from three companies.

Two areas of the Brand Voice Documentation Framework in the `brand-review` skill, from Anthropic's Marketing plugin, deal with this. Audience Awareness records who the brand is speaking to, both primary and secondary audiences, what they care about, their level of expertise and how they expect to be addressed. Tone Spectrum describes how the voice adapts across contexts while remaining recognizably the same brand. Ruben would document farm managers as his primary audience and gardeners as his secondary one under the first area, then describe under the second how the voice shifts between manual, post and sales sheet.